# Anatomy of a Priority Tier Response on the Claude Messages API

Two parts of a Messages API response describe Priority Tier, the legacy service tier whose requests the API prioritizes over all others. It applies only to organizations with an existing capacity commitment, and commitments are no longer sold.

## The body: which tier was assigned

```json
{
  "usage": {
    "input_tokens": 410,
    "cache_creation_input_tokens": 0,
    "cache_read_input_tokens": 0,
    "output_tokens": 585,
    "service_tier": "priority"
  }
}
```

Next to the four token counts, the `usage` object carries `service_tier`. The value `"priority"` shows that this request was assigned to Priority Tier. Anthropic makes that assignment when the organization has sufficient Priority Tier capacity in input tokens per minute and in output tokens per minute. Otherwise the request proceeds at standard tier.

## The headers: the state of the capacity

A request sent with `service_tier="auto"` to a model that has a Priority Tier commitment returns six headers, three for input and three for output:

```text
anthropic-priority-input-tokens-limit: 10000
anthropic-priority-input-tokens-remaining: 9618
anthropic-priority-input-tokens-reset: 2025-01-12T23:11:59Z
anthropic-priority-output-tokens-limit: 10000
anthropic-priority-output-tokens-remaining: 6000
anthropic-priority-output-tokens-reset: 2025-01-12T23:12:21Z
```

The limit and remaining headers hold token counts, and the reset headers hold timestamps. In this example, the input and output reset times differ.

## Reading both together

Eligibility and assignment are separate questions. The presence of the `anthropic-priority-*` headers shows that the request was eligible for Priority Tier, even if it was over the limit. To learn which tier the request was actually assigned, read `usage.service_tier`.